`bootstrapOidc` is the Claude Desktop key you deploy alongside `bootstrapUrl` when you use a separate identity provider with your bootstrap server, the HTTPS endpoint that returns each user's configuration. Supplying it disables origin pinning, the rule that otherwise requires the inference base URL keys to share the `bootstrapUrl` origin. The reason is that the bootstrap server and the gateway are then independent hosts you control. The response can name any HTTPS host, and the integrity of the bootstrap server becomes the only control on where inference traffic is sent.